**My plan is to download Anthropic's signing keys once during customer onboarding and store them permanently. Will that hold up for Claude Managed Agents grants?**

It won't, because Anthropic rotates the keys that sign workload authorization grants, the short-lived JWTs that Claude Managed Agents uses to obtain access tokens from your OAuth server (beta, available by request). Refresh the key set on a regular basis, and refresh it again whenever a grant's `kid` header names a key you don't recognize. The keys are at the `jwks_uri` listed in `/.well-known/openid-configuration` under the customer issuer URL. Fetch them only after the grant's `iss` matches a customer issuer that you stored.